A CA replacement on an MCP tunnel in Claude Enterprise, which swaps the tunnel's certificate authority (CA) for another, has to be complete before you begin changing the tunnel's certificate option. Changing the option means replacing the running install with a second install that uses the new option. If a CA replacement is partway done, finish it, and only then start adding the second install.